**After an `event_start` for `agent.thinking`, my Managed Agents client waits for deltas that never come. Dropped packets?**

Nothing was lost. Claude Managed Agents (beta) live previews support two event types, and only `agent.message` is followed by `event_delta` events. A preview of `agent.thinking` is a single `event_start` that means "thinking has started", with no deltas after it.

The buffered `agent.thinking` event that concludes the preview carries no thinking content either, so there is nothing to read out of it later. Treat it as a progress signal, suitable for switching on a "thinking…" indicator, and stop waiting for text on that ID.